**Our customer traffic isn't on Claude Platform. Same EFS steps?**

*A friend's company linked a staff org to get EFS for employees. We serve Claude to customers too, but through another platform. Copy what they did?*

Not straight away. The starting point for Enterprise Frontier Safeguards (EFS, in beta) depends on who uses Claude and where the traffic runs:

- **Customers' traffic on another platform (your case):** begin by checking EFS availability.
- **EFS offered to your own customers:** create or link an internal organization, a separate organization for staff use of Claude. The link can't be undone.
- **No customers served with Claude:** follow the standard EFS setup on Claude Platform.

Your friend's company took the second path.